An IT manager at a manufacturing company is setting up Claude Enterprise. He has seen other tools get stuck when the employee holding the top-level account changed jobs, and he does not want control of Claude attached to any one staff member. Claude Team and Enterprise plans allow what he needs: the organization's Primary Owner can be a service account that isn't tied to an individual user. The Primary Owner is the role that alone can provision new seats, request data exports and request Primary Ownership transfers, so a service account keeps those powers separate from a particular person. Two limits apply whichever account he chooses. The organization can have only one Primary Owner, and the Primary Owner seat uses one of the plan's licenses.